**Q: I assumed `recentActivities` in Common Room would include the emails my reps sent this person. Does it?**

It doesn't. The contact-research skill in the Common Room plugin describes `recentActivities` as the contact's own activities, newest first, not your team's. When a set time window is needed (the default is the last 60 days), the skill queries the Activity object with `contactId`, `activityTime` and `activityIsUserInitiated` true. Website behavior sits in two other Contact properties with a different window: `recentWebVisitsNumber` gives the visit total and `recentWebPages` gives the top 5 pages, both for the last 12 weeks.